**Service accounts in the Anthropic Terraform provider**

The Anthropic Terraform provider manages an Anthropic organization and its Claude Managed Agents resources as code. It is public beta, pre-release software, and breaking changes may require updates to a configuration. One of its data sources is `anthropic_service_account`, which represents a service account: a named non-human identity within the caller's organization.

The provider's documentation defines a service account narrowly. It is "a pure identity: name + org." The account says who an actor is and which organization it belongs to, while authorization lives on whatever references the account, which the documentation identifies as federation rules.

A service account also carries an org-level role, exposed through the read-only string attribute `organization_role`. The attribute has two available values, "admin" and "developer".

That role limits what a token can do. The documentation states that a token with `org:admin` scope can do only what the service account's roles allow, so the scope does not extend a token beyond those roles. The same passage says where the granting happens: rules granting `org:admin` are managed in the Console.

Three things therefore need to be kept apart when reading a configuration that uses this data source. The first is the identity, a name within an organization. The second is the role recorded in `organization_role`, either "admin" or "developer". The third is the set of federation rules that reference the account and hold its authorization, among which those that grant `org:admin` are managed in the Console.